An infrastructure team's assistant has Claude write server configuration files through a tool. After a malformed file turns up, someone blames the recent change that made tool input stream live and asks whether it corrupts the output.

That change was `eager_input_streaming: true`, which stops the Claude API from buffering and validating the tool's input. It does not create broken parameters. With the buffered default, the server would have delivered the same broken parameter as a single string value. Eager mode moves the failure to the client.

The practical consequence is client-side handling. The Python and TypeScript SDKs use a tolerant parser that can return a silently truncated object, so the team validates input against the tool's schema, runs tools only when `stop_reason == "tool_use"`, and guards the parse errors that the SDKs do raise. A client that has no way to handle invalid JSON should leave the field off.